**Which identity vendors can pull Claude users and roles? We're looking at SailPoint and Saviynt.**

Both have integrations with the Claude Compliance API, and both aggregate users, groups, and roles. SailPoint's integration does this to streamline identity and access management, aggregating organizational users, groups, and roles. Saviynt's integration streamlines identity governance for Claude Enterprise, using the aggregated data to enable centralized visibility, automated access certifications, and lifecycle management.

Each vendor has its own setup guide. For a Claude Enterprise organization, the Primary Owner first enables the Compliance API under Organization settings > API. The Primary Owner or an Owner then creates an access key, and an Owner's key is limited to their own organization.